Whenever Amara's media agency builds a new add-on for its teams, she notes its name in a shared document, which is the only inventory anyone has. She would like her Go release script to register each one with the Anthropic organization and then print the real list.

Two beta methods in the Anthropic Go SDK (anthropic-sdk-go) handle organization plugins this way. `client.Beta.Organization.Plugins.New` creates a plugin with POST /v1/organizations/plugins and returns `*anthropic.BetaPlugin`. `client.Beta.Organization.Plugins.List` sends GET to /v1/organizations/plugins and returns `*pagination.PageCursor[anthropic.BetaPlugin]`, a page of plugin objects.

```go
// newParams is an anthropic.BetaOrganizationPluginNewParams
plugin, err := client.Beta.Organization.Plugins.New(ctx, newParams)

// listParams is an anthropic.BetaOrganizationPluginListParams
page, err := client.Beta.Organization.Plugins.List(ctx, listParams)
```

Neither call takes a plugin ID argument; each receives only the context and its own params value.